**Q: I can see cards for Claude Opus 4.1 and Claude Sonnet 4.5, but what do I read for plain version 4, with no decimal?**

Look for the Claude 4 System Card, located at https://www.anthropic.com/claude-4-system-card. A system card is Anthropic's detailed documentation of its models, and this one covers the Claude 4 models. Its title and address carry only the number 4, without a model name such as Opus or Sonnet, which makes it easy to miss when scanning for one. Claude Opus 4.1 and Claude Sonnet 4.5 have their own cards, listed separately on the Model cards page of the Claude Platform documentation.